# How to take a workspace from creation to archive with the Anthropic Go SDK

These steps use the beta service `client.Beta.Organization.Workspaces` in the Anthropic Go SDK (`anthropic-sdk-go`). It offers `New`, `Get`, `Update`, `List` and `Archive`, and it contains three sub-services named `RateLimits`, `Members` and `ServiceAccounts`. In the code, `ctx` is a `context.Context`, `workspaceID` is a string, and each params variable stands for a struct that your program fills in.

1. **Create the workspace.** `New` sends POST /v1/organizations/workspaces and gives back an `*anthropic.BetaWorkspace`.

```go
var newParams anthropic.BetaOrganizationWorkspaceNewParams
ws, err := client.Beta.Organization.Workspaces.New(ctx, newParams)
```

2. **Add a member.** `Members.Add` posts to /v1/organizations/workspaces/{workspace_id}/members and returns an `*anthropic.BetaWorkspaceMember`. To see who belongs, `Members.List` issues a GET on that same path with `anthropic.BetaOrganizationWorkspaceMemberListParams` and yields `*pagination.Page[anthropic.BetaWorkspaceMember]`.

```go
var addParams anthropic.BetaOrganizationWorkspaceMemberAddParams
member, err := client.Beta.Organization.Workspaces.Members.Add(ctx, workspaceID, addParams)
```

3. **Read or change it.** Both calls target /v1/organizations/workspaces/{workspace_id} and return `*anthropic.BetaWorkspace`. `Get` uses GET with `anthropic.BetaOrganizationWorkspaceGetParams`, and `Update` uses POST with `anthropic.BetaOrganizationWorkspaceUpdateParams`. For all workspaces, call `List` with `anthropic.BetaOrganizationWorkspaceListParams`, which sends GET /v1/organizations/workspaces and returns `*pagination.Page[anthropic.BetaWorkspace]`.

4. **Archive it.** The service has no `Delete` method. `Archive` sends POST /v1/organizations/workspaces/{workspace_id}/archive, and its result is again an `*anthropic.BetaWorkspace`.

```go
var archParams anthropic.BetaOrganizationWorkspaceArchiveParams
archived, err := client.Beta.Organization.Workspaces.Archive(ctx, workspaceID, archParams)
```